**Q: A review case from the Claude platform's beta Compliance API shows an enforcement action of type "refusal". So every message in the case was refused?**

Not necessarily. The refusal action means that at least one listed message ended in a refusal, so it doesn't tell you that all of them did. The object is `BetaComplianceReviewRefusalAction`, and its type field reads:

```json
{"type": "refusal"}
```

It is the one listed type of `BetaComplianceReviewEnforcementAction`, which represents an action that Anthropic took on the flagged traffic. Although refusal is the only type listed, new types can appear, so client code should accept a type that it doesn't know.